A strategy director is about to circulate a drug comparison and asks what final checks it should have passed.

The asset-comps writing style guide in Anthropic's anthropics/life-sciences GitHub repository includes a checklist to verify before an analysis is submitted:

- Every quantitative claim is cited to its specific document, not a homepage, either inline or by reference number.
- Every therapy in development has its stage and trial ID cited.
- All approval dates and timelines are cited.
- Clinical endpoints and efficacy data link to trials or publications.
- URLs are specific and functional.
- Conflicting documents are acknowledged and resolved.

A pipeline drug listed with a phase but no trial ID would fail the second check, and a dead link would fail the fifth.